A developer writing a greenhouse controller asks Claude to reply with phrases like "OPEN VENT 3", then extracts them with regular expressions. The parser breaks whenever the wording shifts.

Tool use on the Claude API delivers the request as structured data. The developer sends a `tools` array in which each tool has a `name`, a `description` and an `input_schema`, a JSON Schema for its arguments. When Claude determines that a call is needed, the response has `stop_reason: "tool_use"` and a `tool_use` content block holding the tool name, a unique `id` and the structured `input`.

In the Python SDK, where `response` comes from `client.messages.create()`:

```python
if response.stop_reason == "tool_use":
    for block in response.content:
        if block.type == "tool_use":
            print(block.name, block.id, block.input)
```

The controller reads the vent number from `block.input`, runs the action itself and keeps `block.id` to label the result it returns.